**Small company here, and we all look over each other's work anyway. Do we really need a review process for skills in Claude Enterprise?**

You don't have to have one. The "Fully open" posture is meant for small or high-trust organizations where members would sanity-check one another regardless and a formal review would just slow them down. To set it up, turn all sharing on and set Publishing, the control for submitting skills and plugins to the organization library, to "Open". Anyone can then build, share, and install. Be clear about what you're accepting: nothing gates the spread, so vetting depends on colleagues checking each other informally, with no procedure behind it.